A small studio building a museum audio-guide generator works in a coding environment other than Claude Code. The team keeps a hand-copied notes file about the Claude API, and the file goes stale. One developer also wants to read exactly what reference material the assistant would be given.

The `claude-api` skill fits, provided the environment supports Agent Skills. It is an open-source Agent Skill with reference material for the Messages API and Claude Managed Agents (beta). Its source lives in the Anthropic skills repository at `https://github.com/anthropics/skills`, where the developer can inspect it.

One `npx` command installs it:

```bash
npx skills add https://github.com/anthropics/skills --skill claude-api
```

The URL names the repository, and `--skill claude-api` names the skill to add. Inside Claude Code this step is unnecessary, because the skill comes bundled there.